A webinar producer wants a short holding clip to repeat in a meeting until the speaker arrives. His programmer needs to read the file, restart it at the end and play it at normal speed.

The virtual camera example in the Zoom plugin for Claude (anthropics/knowledge-work-plugins), written for the Zoom Windows Meeting SDK, does this with OpenCV. It opens the file with `cv::VideoCapture`. A failed read resets the position to frame 0, which loops the clip. Each frame is converted from BGR to YUV420 (I420), the format sent to the virtual camera, and a 33 ms sleep per frame gives 30 fps. The loop, with the send call omitted:

```cpp
cv::VideoCapture cap(video_source_);

while (running_ && video_sender_) {
    cv::Mat frame;
    if (!cap.read(frame)) {
        cap.set(cv::CAP_PROP_POS_FRAMES, 0);  // Loop video
        continue;
    }
    cv::Mat yuv;
    cv::cvtColor(frame, yuv, cv::COLOR_BGR2YUV_I420);
    // send the frame here
    std::this_thread::sleep_for(std::chrono::milliseconds(33));
}
```